`https://code.claude.com/docs/en/zero-data-retention` hosts the Claude Code ZDR documentation, written for Claude Enterprise organizations only. Its subject is ZDR (zero data retention) for Claude Code on Claude Enterprise, including the features that are disabled and the way to request enablement. It does not describe the Legacy ZDR arrangement for the Claude API, which is what covers Claude Code on a Commercial organization's pay-as-you-go API keys.